**Adjusting how often Claude Code shows the session quality survey**

The frequency of Claude Code's session quality survey is configurable. A developer can change it in user or local settings, a project can change it in its project settings file, and an organization can change it through the managed settings it deploys. The key that controls the survey's frequency is `feedbackSurveyRate`.